How does a terminal sign-in become part of a `curl` request? A developer on a public-library reading-list generator asks this after running `ant auth login`. She knows that the `ant` CLI can print an access token, but she is unsure which Claude API header takes it and how the value should be written.

The token travels in the `Authorization` header as a bearer token, meaning the word `Bearer`, a space, and then the token. In a shell, command substitution fills it in:

```bash
curl https://api.anthropic.com/v1/messages \
  -H "Authorization: Bearer $(ant auth print-credentials --access-token)" \
  -H "anthropic-version: 2026-10-21" \
  -H "content-type: application/json" \
  -d '{
    "model": "claude-opus-5-6",
    "max_tokens": 256,
    "messages": [{"role": "user", "content": "Suggest three sea novels."}]
  }'
```

The inner command prints the active profile's access token, refreshing it first if it is expired or near expiry. For CI jobs she would use Workload Identity Federation.